The trigger for a categorization round in `/claude-api hillclimb` is read from the test score of the Claude-powered app being tuned. It fires after two or three consecutive rounds in which that score fails to clear the noise band, despite changes that should have helped. Content iteration then pauses for one round. The categorization itself works on the other split: the cases sorted by root cause are the remaining failures in the train split.